**Q: What goes in Integration Considerations on the S&P Global Corp Dev tear sheet?**

Four themes, according to the Corporate Development (Corp Dev) template of the tear-sheet skill in the S&P Global plugin, which profiles a potential acquisition target:

- **Key risks** are customer concentration, key-person dependency and technology debt indicators.
- **Integration complexity** covers geography, where multi-country is harder, along with employee count and number of products.
- **Synergy signals** are shared customers, complementary products and overlapping technology vendors.
- **Open questions** are the items a corp dev team would need to diligence before making a bid.

The template, kept in the anthropics/financial-services repository, asks for 3-4 substantive bullets here, labeled as analytical observations.